**Q: Am I right that when the Attentive plugin drafts message text, it can follow the brand voice we've already set up?**

That's right. The Claude marketplace listing for Attentive calls this feature copy generation. The Attentive MCP server, which connects an Attentive account to Claude and other AI assistants, drafts message copy that follows your brand voice settings. Saved settings are not the only input, because the copy can instead follow guidance that you provide. The same feature area includes creating tracked short links. The listed tools with matching names are `generate_copy` and `create_short_link`. As with the rest of the plugin, what is available depends on your Attentive account and the capabilities enabled on it.